**Model settings across permission policies (Enterprise Admin Console)**

Model settings, such as the model list, depend on where a Claude Desktop 3P user's connection comes from. If it comes from a per-group permission policy with its own connection, that policy supplies all model settings. Otherwise, the Enterprise Admin Console resolves each model setting separately: the highest-ranked policy that sets it wins, and the organization-wide value fills in when none does. The organization-wide **Disabled models** list applies either way.